A `modelSettings` entry in Claude Code's managed settings lets an admin keep the 1M auto-compact window for a whole organization. Add one entry for each 1M model version:

```json
{
  "modelSettings": {
    "claude-opus-5-5": { "autoCompactWindow": 1000000 }
  }
}
```

The managed value replaces whatever size a developer saved for that model. It isn't a hard lock, because a developer can still override it with the `--autocompact` flag or the `CLAUDE_CODE_AUTO_COMPACT_WINDOW` environment variable.